An engineering director at a logistics company has watched every team start using AI coding agents. Code now arrives faster than anyone can check it, nobody is sure who is responsible for which piece, and her job postings feel out of date. She wants to hear how a company that builds these tools handled the same shift.

A recorded Code with Claude session on running an AI-native engineering org covers those three areas. The speaker is Fiona Fung, Leader for Engineering and Product for Claude Code and Cowork. Fung walks through how the bottlenecks changed at Anthropic in review, ownership and hiring, and she covers the norms that Anthropic rewrote to keep shipping. The director can watch the recording from the session's page at https://claude.com/code-with-claude/session/ldn-running-an-ai-native-engineering-org.